A deploy kills your Node process while a custom tool is halfway through its job for a Claude Managed Agents session (beta). When the client comes back up, it can work out each call's status from the events the session holds and continue. The interrupted tool is then executed a second time, so it has to tolerate a repeat run. This recovery belongs to the TypeScript reference custom tool loop (`@anthropic-ai/sdk` 1.19.0 or later). The basic streaming loop handles neither restarts nor dropped streams.